**How do I create a Managed Agents deployment with plain curl?**

*I don't want an SDK yet. What's the URL and which headers go on the request?*

Send a `POST` to `https://api.anthropic.com/v1/deployments`. That is the Create Deployment endpoint of the Claude API's Managed Agents beta; a deployment is a saved setup (agent, environment, opening events) from which sessions are created. Anthropic's example sets four headers:

```bash
curl https://api.anthropic.com/v1/deployments \
    -H 'Content-Type: application/json' \
    -H 'anthropic-version: 2026-10-21' \
    -H 'anthropic-beta: managed-agents-2026-04-01' \
    -H "Authorization: Bearer $ANTHROPIC_API_KEY" \
    -d @deployment.json
```

The first declares a JSON body, the second pins the API version, the third names the Managed Agents beta, and the last passes your API key as a bearer token. Here `deployment.json` stands for your own file holding the request body.